Mei is archiving a podcast recorded over Zoom. Her script saves the chat correctly, but the audio payloads look like long strings of letters, and she is unsure which messages need decoding.

The manual RTMS WebSocket example in the Zoom plugin for Claude (`anthropics/knowledge-work-plugins`) sorts messages on the media (data) WebSocket by `msg_type`: 14 is audio, 15 is video, 16 is screen share, 17 is transcript and 18 is chat. For audio, video and share, it decodes `content` from base64 into a buffer. Transcript and chat `content` is used directly as text, next to `user_name`.

```javascript
// msg_type 14, in handleAudioData
const audioBuffer = Buffer.from(msg.content, 'base64');

// msg_type 17, in handleTranscriptData
console.log(`[${msg.user_name}]: ${msg.content}`);
```

Mei decodes types 14, 15 and 16 before writing them to disk and stores types 17 and 18 as they arrive.